**Can I tell PR Steward to leave my tests alone on just one pull request?**

*I'm still rewriting the tests on a branch, and I don't want the agent touching them yet. Lint fixes are welcome, though.*

Yes, as long as you opened the pull request. PR Steward, the agent that pushes fixes for review feedback, failing checks, and merge conflicts on your GitHub pull requests, takes instructions from comments. Begin a comment on that pull request with `@claude`, then write what you want. For your situation:

```text
@claude only fix the lint failures. I'm still working on the tests.
```

That comment asks PR Steward to handle one kind of failure on that one pull request.